Expansion plans for a cycling-tour planner cover Spain, Brazil, France, Italy and Germany. The developer's English prototype works well, and she wants to know how close Claude stays to its English level in those markets' languages.

Anthropic publishes zero-shot scores on Global-MMLU, a 42-language extension of the MMLU test set. Each is a percentage of the same model's English score:

| Language | Claude Fable 5.2 | Claude Opus 5.6 | Claude Sonnet 5.6 | Claude Haiku 5.5 |
| --- | --- | --- | --- | --- |
| Spanish | 99.8% | 99.6% | 99.2% | 98.1% |
| Portuguese (Brazil) | 99.4% | 99.3% | 99.1% | 98.1% |
| French | 99.6% | 99.2% | 99.0% | 97.7% |
| Italian | 99.5% | 99.3% | 99.0% | 97.7% |
| German | 99.5% | 99.1% | 98.8% | 97.4% |

The runs used adaptive thinking at `max` effort. The figures compare languages within a model and don't rank models. Within each column, these five languages sit less than 1 point apart, which is measurement noise.